**Q: I remember Bubble planning to let users share screenshots with its AI. Was that on the roadmap, and what else was?**

A: You remember correctly. At the time of its Claude case study, the no-code app platform Bubble was adding multi-modal features, meaning features that take input other than text, such as sharing app screenshots to iterate on generated user interfaces. The other item was debugging: Bubble was integrating its app debugging tools with Claude so that users could fix logic bugs directly. The case study described both efforts under what lay ahead, as work in progress rather than as finished features.